**How Microsoft 365 and Google add-in sessions are labeled**

Sessions from the Claude add-ins for Google Docs, Google Sheets and Google Slides appear among Claude Compliance API local sessions as `office_agents/google_docs`, `office_agents/google_sheets` and `office_agents/google_slides`. Excel, PowerPoint, Word and Outlook sessions in Claude for Microsoft 365 appear as `office_agents/excel`, `office_agents/powerpoint`, `office_agents/word` and `office_agents/outlook`. When the session came from either product family but the specific app wasn't identified, the label is the bare `office_agents`. All of these labels are values of the `product_surface` field.